A developer is building a help assistant for home appliance owners that answers questions from PDF user manuals. Before writing code, she hunts for a setting that switches on document reading. She also wonders whether moving to another Claude model would cost her the ability.

There is nothing to switch on. PDF support, which lets Claude answer questions about the text, pictures, charts and tables in a PDF, is available on every Claude model. It is always on in both the Messages API and Managed Agents. In the Messages API she includes the manual as a `document` content block and puts her question in a `text` block after it.

The platform does affect how she can supply the file. Amazon Bedrock, for example, accepts base64 sources only, and the bedrock-runtime variant lists PDF support for the Messages API alone.